**The action that unlinks every Linked billing customer for good**

All customers unlinked, all OAuth tokens revoked, a client ID that no longer works, and refusals for any request billed to a customer: these are the results of deleting a Linked billing app (Claude Platform OAuth, in beta) in the Claude Console. There is no way to reverse it. Customers won't get an email about it from Anthropic, which makes warning them the developer's job, to be done before clicking **Delete app**.